**List Workspace Rate Limits URL on Google Cloud (Anthropic managed)**

List Workspace Rate Limits, the Claude API's beta endpoint for a workspace's rate limits, is reached on Google Cloud (Anthropic managed) at this URL:

```
https://claude.googleapis.com/v1/projects/$ANTHROPIC_GOOGLE_CLOUD_PROJECT/locations/global/claudeOrganization/invoke/v1/organizations/workspaces/$WORKSPACE_ID/rate_limits
```

The host is `claude.googleapis.com`. A prefix comes first, holding the Google Cloud project, the location `global` and the segment `claudeOrganization/invoke`. The standard path `/v1/organizations/workspaces/{workspace_id}/rate_limits` follows the prefix unchanged, which is why `/v1/` occurs twice in the address.